**Drawing up ownership for a Claude Managed Agents project: what goes in our deploy tooling and what goes in the Java application?**

Split it along two planes. The control plane covers creating and updating definitions, and Anthropic's `ant` CLI owns it: agents and environments live in version-controlled files that `ant apply` syncs. The data plane covers sessions, and your own code owns that.

In practice the Java application holds a stored agent ID and passes it to `client.beta().sessions().create` whenever work arrives. Changing an agent is an update, so it falls on the CLI side. The Java SDK's beta API can also create agents and environments when programmatic provisioning is unavoidable, but those calls belong in setup, away from request handling.